An error in one part of a Claude artifact that someone shared with you can mean you lack access to the data source behind it. Artifacts drawing on connected apps use the connections of whoever is viewing, so the sharer's data doesn't appear in your view. Showing people in the organization results that come from the sharer's own connection happens in only one case: a Claude Data dashboard shared with live sharing (beta).